Four colon-separated parts make up each OAuth scope for Zoom Contact Center agent statuses, assets, call control, campaigns, dispositions, engagements and flows: the prefix `contact_center`, an action (read, write, update or delete), a resource name, and the suffix `admin`. Creating a disposition, for instance, maps to `contact_center:write:disposition:admin`. A developer who needs to match an endpoint to its scope can find these mappings in `granular-scopes.md`, under `skills/oauth/references/` in the Zoom plugin (`partner-built/zoom-plugin`) of the anthropics/knowledge-work-plugins repository on GitHub.